**Configured headers on OAuth requests in Claude Code**

Configured headers for a Model Context Protocol (MCP) server behind an authenticating proxy are added, except `Authorization`, to the sign-in, token refresh, and token revocation requests that Claude Code sends to the server's origin. The origin is the scheme, host, and port in the server's `url`. Signing in through such a proxy requires v2.1.299 or later. A gateway can still block two points: the authorization page, since your browser doesn't send the configured headers, and an authorization server on another origin whose gateway also requires the header. Whoever runs the gateway must let those requests through without it.